**Turning scattered company news into one publication with Claude**

News inside a company spreads across many channels, and keeping up means reading all of them. Claude offers another route: it can read across a company's channels, identify what matters to the person asking, and package the result as a digest styled like a publication. The reader spends minutes on curated material instead of hours catching up across channels and platforms.

The work has three parts. Claude reads the channels it has been connected to, filters them for important discussions, and sorts the updates into sections by topic. What arrives is a clear summary of events, so nobody has to reconstruct the week from separate messages.

Coverage depends on the inputs. Google Drive documents, coupled with the discussions in Gmail and Slack, supply both formal and informal information, and together they give the digest complete coverage. Any further source that holds company information makes the view more complete when it is added.

Claude Academy's example, a digest for October 14-20, shows what the output can look like. Claude delivers it as an interactive HTML artifact, a piece of content that Claude creates and that can be shared by link. A lead story sits at the top with a three-tier headline structure and key metrics. Navigation leads to five sections: Briefing, Product, Customers, Company and Outlook. Interactive charts built with the Chart.js library compare feature request trends between Q3 and Q4 and trace customer feedback volume over time. Article summaries carry a desk attribution and a read time, metric cards show figures such as revenue closed and pipeline status, and deal activity cards are grouped by outcome as closed, pipeline or lost.